Log lines from a food-delivery dispatch tool show something odd: the Guzzle timeout is 8 seconds, yet failed Claude calls take more than 24 seconds before anything is reported.

This is how retries work in the Claude API PHP SDK. When an attempt times out, the SDK tries again, so wall-clock time can reach the timeout times (`maxRetries` + 1), plus backoff, the pause between attempts. With the default `maxRetries` of 2, that is three attempts of 8 seconds, or 24 seconds before backoff. The call then throws `Anthropic\Core\Exceptions\APIConnectionException`.

Lowering either number shrinks the worst case:

```php
use Anthropic\Client;
use GuzzleHttp\Client as GuzzleClient;

$client = new Client(requestOptions: [
    'transporter' => new GuzzleClient(['timeout' => 8.0]),
    'maxRetries' => 1,  // up to 16 seconds, plus backoff
]);
```

The dispatch code catches `APIConnectionException` to handle the final failure.